# Design note: one archive helper for AWS and Google Cloud

**Goal.** A shell helper archives a Managed Agents (beta) session thread, an execution thread within a session, on either Claude Platform on AWS or Google Cloud (Anthropic managed).

**Shared core.** The Archive Session Thread operation is `POST /v1/sessions/{session_id}/threads/{thread_id}/archive`. The helper needs only two arguments, a session ID and a thread ID, because both go into the path and the example requests carry no body. The headers `anthropic-version: 2026-10-21` and `anthropic-beta: managed-agents-2026-04-01` can be constants, as both cloud examples and the Claude API example use identical values.

**AWS branch.** The region appears in the host name and in the signing string.

```bash
curl https://aws-external-anthropic.$AWS_REGION.api.aws/v1/sessions/$SESSION_ID/threads/$THREAD_ID/archive \
    -X POST \
    -H 'anthropic-version: 2026-10-21' \
    -H 'anthropic-beta: managed-agents-2026-04-01' \
    --aws-sigv4 "aws:amz:$AWS_REGION:aws-external-anthropic" \
    --user "$AWS_ACCESS_KEY_ID:$AWS_SECRET_ACCESS_KEY" \
    -H "x-amz-security-token: $AWS_SESSION_TOKEN" \
    -H "anthropic-workspace-id: $ANTHROPIC_AWS_WORKSPACE_ID"
```

**Google Cloud branch.** The shared path is appended after `invoke`, and the location segment is `global`.

```bash
curl https://claude.googleapis.com/v1/projects/$ANTHROPIC_GOOGLE_CLOUD_PROJECT/locations/global/workspaces/$ANTHROPIC_GOOGLE_CLOUD_WORKSPACE_ID/invoke/v1/sessions/$SESSION_ID/threads/$THREAD_ID/archive \
    -X POST \
    -H 'Content-Length: 0' \
    -H 'anthropic-version: 2026-10-21' \
    -H 'anthropic-beta: managed-agents-2026-04-01' \
    -H "Authorization: Bearer $(gcloud auth application-default print-access-token)"
```

**Configuration inputs.** The AWS branch reads `AWS_REGION`, `AWS_ACCESS_KEY_ID`, `AWS_SECRET_ACCESS_KEY`, `AWS_SESSION_TOKEN` and `ANTHROPIC_AWS_WORKSPACE_ID`. The Google Cloud branch reads `ANTHROPIC_GOOGLE_CLOUD_PROJECT` and `ANTHROPIC_GOOGLE_CLOUD_WORKSPACE_ID`, and it runs the `gcloud` command to obtain its access token.

**Split of responsibilities.** Each branch owns its URL prefix, its credentials and the place where the workspace is named. The method, the path suffix and the two Anthropic headers stay in the common code.